Turning on a beta header is not a precondition for asking Claude Fable 5.1 to batch independent tool calls in an agent loop. A Claude API request sent without `mid-conversation-system-clear-at-2026-08-21` lacks turn-scoped system messages, so the sentence goes into the same user message as the tool results. The `tool_result` blocks come first, and a text block follows them with the batching nudge: "First privately list what you need next; then request every item that doesn't depend on another's result in this one response."